All Claude API endpoints can be accessed with short-lived identity provider tokens instead of a long-lived API key, and this includes access that goes through the SDKs or through Claude Code. The feature providing that full coverage is Workload Identity Federation, which Anthropic also refers to by the abbreviation WIF.